**`setup init` is idempotent**

`setup init`, the provisioning command for MCP tunnels on Claude Platform (research preview, programmatic access), is idempotent over the `data/` directory. Re-running it reuses the tunnel ID and certificate authority (CA) stored there and never creates a second tunnel.

```bash
docker compose run --rm setup
```

A new CA is generated and registered only if `data/` is empty or `TUNNEL_ID` has changed. The cap of two active certificates then applies, so revoke one in the Claude Console first when both slots are filled.